**Recovering a host after a self-hosted worker was killed**

Killing a self-hosted Claude Managed Agents worker before teardown has two consequences for attached memory stores. Edits that had not yet synced to Anthropic are lost, and the local working copy stays on disk. Before another session attaches that store on the host, someone has to delete the copy. The thing to remove is the store's leftover directory under `/mnt/memory/`, which `EnvironmentWorker`, the Python, TypeScript or Go SDK worker, would otherwise have cleaned up itself.